**We're a financial firm thinking about Claude. Does Anthropic have anything written for our industry, and what would it cover?**

Yes. Anthropic publishes a guide on claude.com called "Claude for the financial industry", aimed at financial firms. It does three things. First, it walks through each product. Second, it offers customer examples drawn from across the financial industry. Third, it gives tips on how to roll out Claude inside a firm. The guide therefore addresses both the products themselves and the practical matter of introducing Claude within an organization. Its listed reading time is 24 minutes.